An analytics startup generates nightly sales summaries on an Azure VM. Its Entra tenant is registered with Anthropic and a service account exists. The remaining piece is linking the VM's managed identity to that account so the job can call the Claude API.

That link is a federation rule in Workload Identity Federation. For v2.0 Entra tokens it takes this shape, entered in the Claude Console wizard or sent to the Admin API:

```json
{
  "name": "azure-inference-worker",
  "issuer_id": "fdis_...",
  "match": {
    "audience": "<APP_ID>",
    "claims": {
      "oid": "<object ID>",
      "tid": "<TENANT_ID>"
    }
  },
  "target": {
    "type": "service_account",
    "service_account_id": "svac_..."
  },
  "workspace_id": "wrkspc_...",
  "oauth_scope": "workspace:developer",
  "token_lifetime_seconds": 600
}
```

`issuer_id` names the tenant's issuer record. Under `match`, `<APP_ID>` is the audience app registration's client ID, `oid` is the managed identity's object ID, and `tid` is the tenant ID. `target` names the service account. The `600` is the lifetime of the Anthropic access token that the exchange returns.